**Only the primary model is checked for mid-conversation system support**

Before accepting system-level context in the middle of a session, the Claude Managed Agents API (in beta) looks at a single model: the agent's primary one. A `system.message` event reaches the primary thread alone, so whichever models the subagents run on are outside the check. If the primary model cannot take mid-conversation system injection, the event is rejected, and the validation error returned is `model_does_not_support_mid_conversation_system`.